**Q: Reviewing a PR that defines a Claude Managed Agents environment. It has no networking setting at all. Should I flag that, and what should I ask for?**

Flag it. The environment (the sandbox config that sessions run in) should set networking explicitly instead of relying on the API default. The choices are `limited` and `unrestricted`.

Ask for `limited` with only what the job needs: `allow_package_managers: true` if it installs packages, `allow_mcp_servers: true` or each MCP server domain in `allowed_hosts` if the agent declares MCP servers, and the target sites in `allowed_hosts` if `web_search` or `web_fetch` is enabled. Accept `unrestricted` only when the author can show that the agent must reach hosts that can't be listed in advance.